**Wrong route, wrong role or disabled service on Google Cloud**

Requests to Claude Models on Google Cloud (Anthropic managed) must pass a Google Cloud check before Anthropic receives them. Calling a route that Google Cloud doesn't offer yields a 403 containing `Permission 'UNKNOWN' denied`. Granting IAM roles won't clear that one, and the request path is what needs attention. For a 403 generally, verify that the project has `claude.googleapis.com` enabled and that the caller holds an IAM role permitting the request.